**`stream.get_final_message()` after a mid-stream block on Claude Fable 5**

In the Anthropic Python SDK, `stream.get_final_message()` returns the assembled message of a streamed request. When a safety classifier blocks Claude Fable 5 mid-stream and server-side fallback (a beta feature) is configured, that message holds three parts in order: Fable's partial output, a `{"type": "fallback"}` content block, and the fallback model's continuation. No streamed content is thrown away. If `stop_reason` is `"refusal"`, every model in the chain refused.

```python
from anthropic import Anthropic

client = Anthropic()

with client.beta.messages.stream(
    model="claude-fable-5",
    max_tokens=1024,
    messages=[{"role": "user", "content": "Hello, world"}],
    betas=["server-side-fallback-2026-06-01"],
    fallbacks=[{"model": "claude-opus-4-8"}],
) as stream:
    final = stream.get_final_message()

if final.stop_reason != "refusal":
    text = "".join(b.text for b in final.content if b.type == "text")
    print(f"{final.model}: {text}")
```